**How to replace a line of text with the Claude Messages API browser toolset**

Three actions of the browser toolset in the Claude Messages API can be combined to select a line on a web page, remove it and enter new text.

1. **Select the line with `triple_click`.** Its input type, `BrowserTripleClickInput`, describes a triple left-click aimed either at a viewport coordinate or at an element reference. An element reference is an identifier such as "ref_7" returned by an earlier `read_page` or `find` result. Three clicks typically select a line or a paragraph.

2. **Press keys with `key`.** This action presses one key or a key chord. Join modifiers to a key with "+", as in "ctrl+a" or "cmd+shift+p". Separate presses with a space to run them in order, as in "Backspace Backspace Delete". Common names such as "Return", "Tab", "Escape" and "BackSpace" are supported, so a press of "BackSpace" is available for deleting.

3. **Enter the new text with `type`.** The input, `BrowserTypeInput`, has a `text` string that is typed literally wherever the focus currently is:

```json
{
  "text": "Quarterly planning notes"
}
```

4. **Name a tab only when needed.** The `type` input also accepts an optional `tab_id` that names the tab to act on. The example above omits it, so the text goes to the active tab. The `wait` action handles `tab_id` the same way and falls back to the active tab. `scroll` and `javascript_exec` also take an optional `tab_id`.

Because `type` enters a literal string, pressing a named key like "Return" after the text is a job for a separate `key` call.